Segments, in Anthropic's warehouse skill skeleton of June 3, 2026, are the named canonical population filters in the semantic layer, the governed path that Claude must try first for data questions. During the Discover step, when Claude searches measures and dimensions by keyword, the skeleton tells it to "always check segments". The stated reason is that hand-rolled WHERE clauses for these filters are "the dominant wrong-answer mode".